`setupTokenSecret` must be the only entry under `certificates`, and must name the `tunnel-setup` Secret, when you replace a setup-created certificate authority (CA) for a Claude Enterprise MCP tunnel on Helm or Argo CD. In addition, `tunnel.domain` has to be set and `setup.skip` can't be `true`. Recreate the Secret in the `mcp-tunnel` namespace, pasting the Owner-created setup token at the silent prompt:

```bash
kubectl -n mcp-tunnel delete secret tunnel-setup --ignore-not-found
(
  printf 'Setup token: '; read -rs TOKEN; echo
  [ -n "$TOKEN" ] && printf %s "$TOKEN" |
    kubectl -n mcp-tunnel create secret generic tunnel-setup \
      --from-file=setup-token=/dev/stdin
)
```